Roofing crews text a contractor's assistant before heading out. In testing on Claude Managed Agents (beta), the event stream shows an `agent.custom_tool_use` event for `get_weather`, and the developer's Python loop has no branch for it yet.

That event means the client must run the function and return the output. The arguments arrive in `event.input`, which unpacks straight into the call. The reply is a `user.custom_tool_result` event whose `custom_tool_use_id` is set to `event.id`:

```python
if event.type == "agent.custom_tool_use":
    result = get_weather(**event.input)
    client.beta.sessions.events.send(
        session.id,
        events=[
            {
                "type": "user.custom_tool_result",
                "custom_tool_use_id": event.id,
                "content": [{"type": "text", "text": result}],
            }
        ],
    )
```

The result string travels as a text block inside `content`. The Claude Agent SDK performed this dispatch automatically; here it is explicit.